**Custody and review: who answers for an end customer's data under EFS on Amazon Bedrock**

Two questions come up for every customer of a platform that offers Enterprise Frontier Safeguards (EFS) through Amazon Bedrock: where does the retained data go, and who reviews Safety Cases? One decision answers both.

EFS keeps retained prompts and responses in storage that the customer controls. A *platform* is a company that serves Claude to its own customers, called *end customers*, through Amazon Bedrock. It can offer EFS for the models that EFS covers, and never for traffic that includes protected health information (PHI).

The storage consists of an S3 bucket and a KMS key. For each eligible end customer, the platform decides who holds the pair, and the holder also reviews Safety Cases. Three arrangements result:

1. The end customer is eligible and the platform holds the bucket and key. Data lands in the platform's bucket, and the platform reviews.
2. The end customer is eligible and holds the bucket and key itself. Data lands in the end customer's bucket, and the end customer reviews.
3. The end customer is not eligible. Data goes to Amazon's storage, and Amazon reviews.

Whichever party holds the bucket, the traffic is separated the same way. Every end customer who uses EFS has its own Bedrock project inside the platform's AWS account. The platform links that project to a *user profile* in its Anthropic organization, and the profile identifies the end customer to Anthropic. Because each project maps to one profile, Anthropic can isolate an issue with one end customer from the others.